A furniture retailer runs a PHP job that writes product descriptions with Claude. To pace itself, the job keeps a home-made counter of calls and sleeps at guessed intervals.

Rate-limit information is available in the Claude API's response headers, and the PHP SDK exposes them through `->raw`, which returns the HTTP response. `getHeaderLine()` reads a header by name:

```php
$response = $client->messages->raw->create([
    'model' => 'claude-opus-5-6',
    'maxTokens' => 1024,
    'messages' => [['role' => 'user', 'content' => 'Describe an oak bookshelf.']],
]);

echo $response->getHeaderLine('anthropic-ratelimit-requests-remaining'), "\n";
echo $response->getHeaderLine('anthropic-ratelimit-tokens-reset'), "\n";
$message = $response->parse();
```

The job can base its pacing on `anthropic-ratelimit-requests-remaining` and `anthropic-ratelimit-tokens-reset`, and still get the usual message from `parse()`. When a call ends in an error, the headers are found on the exception: catch it as `$e` and read them from `$e->response`.